**Q: Last night I restructured my Claude app's entire prompt after reading one awful transcript, and the eval dropped. What went wrong?**

You overgeneralized, which is the most common way to push the score down when hill-climbing (changing the app and rerunning a fixed eval, round after round). A single vivid failure suggested a pattern, and the whole prompt got rebuilt around it. Before the next attempt, go through the train transcripts and count how many cases actually show that behavior. Then size the edit to the count: a behavior that recurs across many cases can justify a substantial change, while one seen in a lone case doesn't justify rewriting the prompt.